**Q: I keep getting a permission rule warning in Claude Code, and the rule isn't in any settings file of mine. The parentheses say "managed policy settings". How do I clear it?**

You can't clear it yourself. That rule comes from managed settings, the configuration your organization deploys. In the full "is not matched by file permission checks" warning, the parentheses that name the rule's origin read `managed policy settings`. To confirm, run `/permissions` and select the rule, and its details read `From enterprise managed settings`.

Forward the warning to whoever maintains your managed settings so they can correct the rule. The same applies to a "matches no tool" row about a misspelled tool name: when `/permissions` shows `From enterprise managed settings`, send the row to the maintainer.